**How to Set Up Foundation-Tier Behavioral Monitoring for an AI Agent**

In Anthropic's Zero Trust for AI agents guide, Foundation is the minimum viable security tier, suited to smaller deployments or initial implementations. These steps follow its Foundation recommendations for baselines, anomaly detection and response.

1. **Write down intended behavior.** Document the capabilities the agent is meant to have and the access patterns it is expected to show. This manual definition is the agent's baseline.
2. **Mark the boundaries.** Decide which departures from that behavior should trigger alerts.
3. **Set thresholds.** Choose limits for metrics like API call rates, data access volumes and error frequencies, and alert when a limit is exceeded. This method targets obvious deviations.
4. **Put automated triage first.** Route every alert through an automated first-pass investigation before any human sees it. A triage agent produces a structured disposition (query, think, report).
5. **Send alerts to security operations.** The team investigates with the model-drafted triage context already attached.
6. **Prepare procedures.** Establish how to respond to common alert types.
7. **Keep definitions current.** Review and update them as the agent's functions evolve.

Moving to the Enterprise tier changes how the baseline is produced. Instead of relying on manual definitions, the organization deploys monitoring that observes the agent during normal operations and establishes statistical baselines, identifying typical tool usage patterns, access frequencies and data volumes.